**What Claude for Google Workspace can reach**

Claude for Google Workspace, a beta sidebar for Docs, Sheets, and Slides, is designed to see and work on only the file it is opened in, plus any connectors you turn on. One exception exists. If you or your admin grants the Sheets permission for native Google charts, Claude can create spreadsheets and can read, change and delete any spreadsheet you can open, from all three apps. Claude can't open, create, or copy other kinds of files in Drive, and it can't export the file as a PDF or download.